**Q: I've been trimming the webhook-demo agent config from claude-quickstarts. My understanding is that the tools entry is one thing I can't drop or swap for the server's default toolset. Is that correct?**

Yes. In `webhook-demo.md`, this entry is required, and it must be exactly this toolset:

```yaml
tools:
  - type: agent_toolset_20260401
```

`agent_toolset_20260401` is the toolset that the SDK runners and `ant beta:worker run` serve from inside the self-hosted sandbox. A server-default toolset includes tools that the runner does not own. When the agent is configured that way, the session stalls while it waits on those tools. Keep `type: agent_toolset_20260401` in the list for the webhook-demo agent, whichever webhook-started provider you deploy it with.